Priya trains new account reps at a packaging wholesaler. One of them asks which customer emails are the simplest to get recorded against a sale in HubSpot, and she wants a short checklist.

The log-email example in the crm-autopilot skill, part of Anthropic's small-business plugin, names four things that make its scenario the happy path, the case that runs without complications:

- A single unambiguous deal association, so no fuzzy (approximate) match is needed.
- A contact who already exists, so no creation flow runs.
- A descriptive thread subject, usable as-is for the activity title.
- A summary focused on decisions and numbers rather than the full thread transcript.

In the example's made-up data, existing contact Sarah Lin has one open deal, the subject is "Acme Q2 pricing follow-up," and the summary records 50 seats at USD 360/seat with a signed SOW coming Friday.